When a hookify rule file can't be read or written during a toggle, manual editing is the fallback that Claude is told to suggest, along with naming the specific error that occurred. An empty selection is handled differently: with no rules chosen, Claude informs the user that nothing was changed. Both responses are listed as edge cases in the hookify plugin's configure command, defined in `plugins/hookify/commands/configure.md`.